A root with public trust is turned away by Anthropic if you offer it as your own certificate authority (CA) for a Claude Enterprise MCP tunnel. It fails the type requirement, which calls for a private, self-signed root. An intermediate CA fails that same requirement but behaves differently: its upload goes through with no error, and each request fails afterward when the tunnel has no other CA.